Running several Discord bots on one machine, each with a different bot token and a separate allowlist, calls for a distinct directory per instance. Someone with two bots connected to Claude Code, for example, would use two directories. In the Claude Code Discord plugin, the directory for an instance is chosen by pointing `DISCORD_STATE_DIR` at it.